Unified Claude, the Claude Enterprise experience in which chat and Cowork become one, keeps a user's history when the organization moves to it. Old chats carry over, and so do Cowork sessions. One exception applies: a session that was run locally stays on the computer where it ran. The unified experience isn't yet offered to organizations that use zero data retention for Claude Code, the HIPAA-ready configuration, or customer-managed encryption keys.